**Reading Claude Code metrics together**

A single telemetry figure from Claude Code says only part of what a team wants to know. The Claude Code ROI guide in the anthropics/claude-code-monitoring-guide repository shows this with two output metrics. The first, `claude_code.lines_of_code.count`, tracks code additions and modifications and earns a low reliability rating, since a refactoring may shrink the code and still make it better. The second, `claude_code.commit.count`, tracks commits made with Claude assistance and earns a medium rating, since one team commits often while another commits in large batches.

The guide proposes four ways to draw insight from the metrics. The first concerns conversion. The metric `claude_code.session.count` records how many CLI sessions were started, and alone it shows tool adoption and usage frequency. Set beside the pull request (PR) count, it measures how Claude sessions convert into completed work.

A second pairing places token usage patterns next to commit frequency, with the aim of understanding whether high token usage correlates with code quality.

The third reading uses `claude_code.code_edit_tool.decision`, which logs the permission decisions that developers make on the code editing tool. Because it reveals how often suggested changes are accepted or rejected, the guide treats it as a way to track developer confidence in Claude's suggestions.

The fourth is cost per PR, calculated by taking total costs for a time period and dividing them by the number of PRs in that period.

The guide's stated key insight is that Claude Code's built-in metrics work best when a team combines them with the Git and project management data it already has.